Discussion notes belong to a single breakout room, whereas a meeting agenda should be visible in every room. A Zoom App can keep the two apart through its storage keys: the notes load under the per-room `meetingUUID` with the prefix `room:`, and the agenda loads under the original meeting's `parentUUID` with the prefix `meeting:`. The Zoom plugin for Claude presents this in its breakout room guide as the pattern "Room-Specific vs Global State".

```javascript
// Room-specific state (e.g., room discussion notes)
const roomState = await loadState(`room:${meetingUUID}`);

// Global state (e.g., meeting agenda visible in all rooms)
const globalState = await loadState(`meeting:${parentUUID}`);
```